**Telling an update from a new library entry**

A member's submission to the organization library either proposes a new entry or proposes to update one that already exists. Anthropic's Compliance API shows the difference on the `org_library_submission_created` record returned by `GET /v1/compliance/activities`. A proposed update points to the existing entry it would change, and a new entry leaves that pointer unset. The optional field to check is `updates_published_plugin_id`.